Before launching two kiln-scheduling agents that share firing notes, a ceramics studio's developer starts sketching a merge routine for clashing updates and wants to know what already happens without one.

For a memory store attached with `access: "read_write"` in a self-hosted sandbox of Claude Managed Agents (beta), the worker that syncs the store settles each clash itself. A conflict is a memory that changed on both sides since the previous sync, and it is resolved at the next sync:

| Store | Sandbox | Outcome |
| --- | --- | --- |
| Changed | Changed | The store's version overwrites the file. |
| Changed | Deleted | The store's version is written back to the sandbox. |
| Deleted | Changed | The memory is created again from the file. |

In the first two cases, the agent's edit or deletion is lost although its tool call succeeded. The agent isn't told, and only a warning in the worker's log shows it.